**Q: I'm contributing to Anthropic's Small Business plugin and noticed loads of USD figures in the reference files. The plugin is meant to be global, so don't those all need rewriting?**

They don't. The reference files carry hundreds of illustrative figures written like `USD 1,240`, and the plugin's currency and locale rule says they may stay in USD. They are examples of shape and tone, not output. The rule governs what a skill emits for a real business, not what a reference file shows as an illustration. When you write new examples, you may use any currency, and the rule describes a mix of currencies across the plugin as fine and mildly preferable.